A developer of a warehouse inventory assistant compares two logged Claude API calls. Both keep a product catalog for an hour and recent chat for five minutes, but one shows only reuse charges and the other only storage charges.

Prompt caching bills mixed lifetimes using three token positions: `A` (last cache hit), `B` (last 1-hour `cache_control` breakpoint after `A`, or `A` if none) and `C` (last breakpoint). In the first call, the earlier 1-hour breakpoint missed while the final 5-minute breakpoint hit. All three positions land on that hit, so the whole cached prefix is a cache read with no writes. In the second call, no breakpoint hit, making `A` zero. Tokens up to `B` are billed as 1-hour writes, and those from `B` to `C` as 5-minute writes.